**Confirming that a Claude apps gateway booted cleanly**

One request tells an operator whether a self-hosted Claude Code gateway is running, loaded a valid config, and passed every boot check. A healthy reply is JSON containing `issuer`, `device_authorization_endpoint`, `token_endpoint`, and `grant_types_supported`, where the last field lists the device_code grant (`urn:ietf:params:oauth:grant-type:device_code`) and `refresh_token`. A failed request means startup never finished, and the gateway's stderr is the place to look. That JSON is the Claude apps gateway discovery document, retrieved in the first of three sign-in checks, with `<gateway>` standing for the gateway's hostname:

```bash
curl -s https://<gateway>/.well-known/oauth-authorization-server | jq
```